**What the Claude Code Base Action does**

The Claude Code Base Action is a GitHub Action, published at anthropics/claude-code-base-action, that runs Claude Code within GitHub Actions workflows. It can be used to build any custom workflow on top of Claude Code. Its README sends one group of users elsewhere: people who simply want to tag @claude in issues and pull requests out of the box are pointed to the Claude Code action and GitHub app at anthropics/claude-code-action.